Warp began changing its flagship product in 2024, evolving it from a terminal into an agentic development environment, meaning a workbench for running, managing and scaling agents. The company optimized the Warp Agent for complex coding tasks. It also added support for multi-agent workflows and code editing directly into the terminal.